**Two tests before claiming an existing plugin**

A ski resort's script lost the response while creating a lift-status plugin. Its second try reports that the name is in use, and the script simply carries on with whatever plugin holds that name.

In the Plugins API on Claude Platform, a resent Create a plugin request that returns `409 plugin_name_taken` needs verification. If the response has a `details.plugin_id`, get that plugin and go on with it only when both conditions hold:

* It is yours: its `created_by` is an `api_actor` with your key's `api_key_id`. If runs share the key or the ID is unknown, also compare `release_notes` on the version that `latest_version_id` names.
* Its `created_at` is not earlier than your first attempt, allowing for a difference between your clock and the server's.

In any other case, including a response with no `details.plugin_id`, handle it as an ordinary `plugin_name_taken` error.